`@anthropic-ai/claude-code` is the npm package for Claude Code. On a machine with Node 18 or later, this command installs Claude Code for use in the terminal:

```
npm install -g @anthropic-ai/claude-code
```

One warning applies to this route: the command should not be run with `sudo`. An install done with `sudo` leads to file-permission problems later on. Once the install finishes, `claude --version` verifies it.